**Two test suites, two outputs that look alike**

Unit tests and integration tests are running side by side as async tool calls on the Claude Messages API, and both will report pass and fail counts. Starting each report with its job ID can help `claude-opus-5-6` match the counts to the right call. Timing matters as well: counts placed in the opening `status: "running"` reply may look like a conclusion and make the model regard the call as over. The counts and the repeated ID belong in late results, the `tool_result` blocks sent afterward for the same call.